Diego builds a lesson-planning tool for music teachers. A teacher states what a finished plan should achieve, and evaluation results come back later. To link the results to the teacher's goal, Diego has been inventing his own labels and matching by timestamp.

Managed Agents on the Claude API (beta) supplies the link. After the client sends a `user.define_outcome` input event, the session event stream at `GET /v1/sessions/{session_id}/events/stream` echoes it as `BetaManagedAgentsUserDefineOutcomeEvent`. The echo carries an `outcome_id`, which the server generates, so Diego reads the value from the stream and does not make it up.

Subsequent `span.outcome_evaluation_*` events, such as `span.outcome_evaluation_start` and `span.outcome_evaluation_end`, reference that `outcome_id`. Diego can store it next to the teacher's goal when the echo arrives and then file each evaluation event under the matching goal.